A finance analyst is reading a subscription contract that rolls over automatically each year. It is governed by New York law, and he asks the legal team whether state law has anything to say about the notice that comes before a rollover.

The saas-msa-review skill in Anthropic's claude-for-legal repository (commercial-legal plugin) raises this in its jurisdiction delta check, which compares the contract's actual governing law with the assumptions in the team's playbook. The skill notes that California, New York (GBL §527-a) and Illinois (815 ILCS 601) have auto-renewal statutes with specific consumer/B2B notice requirements, and that other states vary. It marks the item `[jurisdiction — verify]`, leaving confirmation to a lawyer. When the playbook's auto-renewal position is unenforceable, restricted or subject to statutory override under the contract's governing law, Claude is told to flag that conflict with the same tag.